Claude Tag, the Claude app that works in Slack channels, has a keyword search that reaches all public channels in the connected workspace by default. A healthcare organization using it should therefore keep protected health information (PHI) out of every public channel, not only the ones where Claude responds. Any private channel that Claude has been invited to must be free of PHI as well.